One PHP program can use two HTTP clients against the same Claude Managed Agents session: a streaming Guzzle client for reading events and the SDK's default client for everything else. No global switch is involved. The streaming client is attached only where the beta event stream is opened, through the `transporter` entry of `requestOptions`, while the call that posts a message carries no such option.

```php
$streamingClient = new GuzzleHttp\Client(['stream' => true]);

$stream = $client->beta->sessions->events->streamStream(
    $session->id,
    requestOptions: ['transporter' => $streamingClient],
);

// Default client: no transporter here
$client->beta->sessions->events->send(
    $session->id,
    events: [['type' => 'user.message', 'content' => [['type' => 'text', 'text' => 'List the failing tests']]]],
);
```